Before recommending an automation product to her clients, an operations consultant asks whether people really use it at volume or whether it is mostly a demo. Anthropic's case study on Tasklet, a startup whose cloud agents run on Claude, gives usage numbers from five months after launch. Customer agents were executing 450,000 agent actions per day, spread across thousands of agents. An agent action here means a tool call, and the case study uses both terms for the same daily figure. Users were also creating roughly 2,000 new agents daily, automating work that ranged from email triage to revenue reconciliation. When she quotes these numbers, she can attribute them to Anthropic's Tasklet case study and note that they describe the five-month mark.